A data engineer has modified the stage of Anthropic's healthcare contracts skill that reads through every document in a collection. Rerunning it over hundreds of agreements to test one edit seems excessive, and she also needs to check documents that are handled as a group.

That stage is the sweep, implemented in `sweep.mjs`. It has no agent loop and runs one toolless extraction per document. The contracts `verify` skill in anthropics/healthcare says to check it with `--limit 2`, against a scratch database. She gets one by pointing the `CLAUDE_HEALTHCARE_DATA` environment variable at a scratch parent directory, since tests must never touch the live database.

For the grouped case, she also passes `--groups` with a JSON describing one family of two documents. Afterwards she should find workers named `family:<label>` in `shard_coverage`.